**Q: As we scale Claude Cowork, I'm being asked about "memory" and "Office agents." What are they, and how should I decide on them?**

Memory enables Claude Cowork to retain context across sessions. Evaluate it by asking what level of persistent context fits your organization's data policies.

Office agents, also called Claude across apps, lets Claude work across applications. The deciding question there is whether your teams' workflows cross application boundaries, as when a piece of work starts in one application and finishes in another.

Anthropic's administrator guidance suggests handling both as governance decisions, not mere feature toggles, alongside network egress and web search.